**`identity_settings_changed` in Claude Desktop deployment activities**

`identity_settings_changed` is an optional array of strings on the `claude_desktop_deployment_configuration_updated` activity, which the Compliance API returns from `GET /v1/compliance/activities`. That activity is recorded when an administrator creates or replaces the organization's Claude Desktop deployment configuration. The array names the settings that are not URLs but decide whose provider, project, account, tenant or client members' desktop apps use, and whose value the update added, changed or removed. Each entry is a setting path; the values themselves are never included.

```json
{
  "type": "claude_desktop_deployment_configuration_updated",
  "identity_settings_changed": ["inference.provider"]
}
```